Grouping by API key is an option that Anthropic added to the Developer Console on December 4, 2024. It came to two pages: Usage, at console.anthropic.com/settings/usage, and Cost, at console.anthropic.com/settings/cost. With the option, the Claude API figures on either page could be grouped according to the API key involved.